**An old comment in our repo says the Anthropic Bedrock client ignores the AWS profile when picking a region. Still true?**

That comment is out of date once you are on the `anthropic` Python SDK 1.x. Honouring the profile for region lookup is new in 1.x: both `AnthropicBedrock` and `AsyncAnthropicBedrock` will use the region configured for the boto3 session / `aws_profile`.

Keep the ordering in mind when you rewrite the comment. The profile is the last source consulted. An `aws_region=` argument is checked first, then the `AWS_REGION` / `AWS_DEFAULT_REGION` variables, and the profile's region applies only if neither of those gave an answer. If the profile has no region either, constructing the client raises `ValueError`.